# Test checklist: git-aware segments in a Claude Code status line

Claude Code sends session JSON on stdin to the status line script and displays what the script prints. A script that shows repository details should be tried against each of these situations.

| Situation | Expected JSON |
| - | - |
| Directory outside any git repository | No `workspace.repo.host`, `owner` or `name`; no `pr.number` or `pr.url` |
| Git repository without an `origin` remote | `workspace.repo.*` absent, since it is parsed from `origin` |
| GitHub project | Values such as `"github.com"`, `"anthropics"`, `"claude-code"` |
| gitlab.com project nested in subgroups | `workspace.repo.owner` is the whole namespace path, such as `"group/subgroup"` |
| No extra directories | `workspace.added_dirs` is an empty array |
| After `/add-dir` or `--add-dir` | The added directories are listed in `workspace.added_dirs` |
| Pull request not yet found, merged or closed | `pr.number` and `pr.url` absent |
| Open pull request on the current branch | Number and URL match the footer PR badge |
| Hook-based worktree | No `worktree.branch` or `worktree.original_branch` |

Two cases need closer attention. An open pull request does not guarantee `pr.review_state`. That field may be absent on its own, and otherwise holds `approved`, `pending`, `changes_requested` or `draft`.

A Claude Code worktree session supplies `worktree.name`, `worktree.path` as an absolute path, and `worktree.original_cwd`, the directory Claude was in before entering. Unless the worktree is hook-based, it also supplies `worktree.branch` (for example `"worktree-my-feature"`) and `worktree.original_branch`, the branch checked out beforehand.